The Claude API's Delete Invite endpoint, `DELETE /v1/organizations/invites/{invite_id}`, returns an object with three fields when it succeeds in deleting a pending invite. The `type` field names the deleted object type, and for Invites it is always `"invite_deleted"`. The other two fields, `invite_id` and `id`, are strings that carry the ID of the Invite. Of those two, `id` is deprecated in favor of `invite_id`, and both hold the same value.